**The fixed 0.13 seconds in the latency sweep's timings**

A fixed 0.13 seconds per call stands in for the network in the sweep timings of the Claude Cookbooks latency cookbook, so a reader's own client will see numbers that differ by network. The rest of each figure is the service's timing of the request, minus any wait on a step unique to the authors' test harness. Per call, the log records seconds, time to first token with thinking included (`call_first_token_secs`), and output and thinking tokens. Each counted `desk_agent` attempt also has its setting, task and totals, always with `caching` set to `"on"`. The file is `results/sweep.jsonl`.